After two aquarium-supply retailers merged, their fish-compatibility advisor was scheduled to move to whichever cloud the combined company picks. Shoppers like the panel explaining why Claude warned against a pairing of species, and the developer needs to know which destinations would keep it.

That panel relies on streaming thinking summaries, where a request sets `display` to `"summarized"` in `thinking` and receives a summary of Claude's reasoning before the answer. Beyond the Claude API, the feature is stable on these platforms:

- Amazon Bedrock
- Amazon Bedrock (bedrock-runtime)
- Claude Platform on AWS
- Microsoft Foundry
- Claude Models on Google Cloud (Anthropic managed)
- Claude Models on Google Cloud (Google managed)

Whether the company settles on AWS, Microsoft Foundry or either form of Claude Models on Google Cloud, the feature is offered there with stable status. The advisor also needs one of the supported models, such as `claude-opus-5-6` or `claude-sonnet-5-6`.